**Claude.ai sharing update types in the Compliance API**

`claude_ai_integration_sharing_enabled`, `claude_ai_chat_sharing_enabled` and `claude_ai_chat_external_sharing_enabled` are `type` values for entries in the `updates` array of a `ClaudeOrganizationSettingsUpdated` activity, returned by `GET /v1/compliance/activities`. The first records a change to the organization's Claude.ai integration sharing setting. The second covers chat sharing. The third covers external chat sharing, which means inviting addresses outside the organization. Each one reports `current_value` and `previous_value` as optional booleans that can be null.